**Q: What accuracy should random guessing get on the Cookbook's insurance tickets? Exactly 10%?**

Roughly 10%, not exactly. The Claude Cookbook guide "Classification with Claude" (May 19, 2024) sorts insurance support tickets into 10 categories, so picking a category at random is expected to achieve about 10% accuracy. The guide's own sample run of its Python random classifier, which returns `random.choice(labels)` from the list of category names, scored 0.16 accuracy on the 68 test examples.

The per-category numbers in that run were uneven. Quotes and Proposals reached an f1-score of 0.40, while Billing Inquiries, General Inquiries, Policy Comparisons and Account Management all scored 0.00. The guide treats this result as chance performance and uses it as the lower bound that a real classification approach should significantly outperform.